A developer of a document-review product needs to reach an API path for which the Anthropic Python SDK has no typed method. His workaround is a second HTTP client with a hand-written retry loop, maintained next to the SDK client.

The SDK is typed for the documented Claude API, yet it can also call undocumented endpoints. The client has methods named after HTTP verbs, including `client.get` and `client.post`. In this example, `/foo` stands in for the path:

```python
import httpx2
from anthropic import Anthropic

client = Anthropic()

response = client.post(
    "/foo",
    cast_to=httpx2.Response,
    body={"my_param": True},
)

print(response.json())
```

The call passes `httpx2.Response` as `cast_to` and the payload as `body`, then reads the result with `response.json()`. Options set on the client, retries among them, apply to these requests too, so he can drop his own retry loop.